The argument to `JsonValue.from(...)` in the Anthropic Java SDK for the Claude API can be a Java `List` or `Map`. A list yields a JSON array, a map yields a JSON object, and lists stored as map values yield arrays nested inside that object. Each comment below gives the equivalent JSON.

```java
import com.anthropic.core.JsonValue;
import java.util.List;
import java.util.Map;

// ["Hello", "World"]
JsonValue arrayValue = JsonValue.from(List.of("Hello", "World"));

// { "a": 1, "b": 2 }
JsonValue objectValue = JsonValue.from(Map.of("a", 1, "b", 2));

// { "a": [1, 2], "b": [3, 4] }
JsonValue complexValue = JsonValue.from(Map.of("a", List.of(1, 2), "b", List.of(3, 4)));
```